**Q: How can I use Claude to see whether my FBA stock is about to run out?**

Use the stockout command in the Amazon Selling Partner plugin:

```
/sp-stockout-check
```

It checks your FBA (Fulfillment by Amazon) inventory for stockout risk, meaning the risk of running out of stock, and offers restock or price options with your approval. The plugin's Claude marketplace listing words it as "Check your FBA inventory for stockout risk and get restock/price options (with your approval)". The Amazon Selling Partner plugin works by connecting an Amazon Seller Central account to Claude, and it is currently in beta.